**Worked example: planning study for an agent project**

A developer named Ines plans to build an agent with Claude on Vertex AI and wants a reading order from the Claude Academy course "Claude with Google Cloud's Vertex AI". She reads the list of its eight modules: Accessing Claude with the API, Prompt evaluation, Prompt engineering techniques, Tool use with Claude, Retrieval Augmented Generation, Features of Claude, Model Context Protocol, and Agents and workflows, with a final assessment after them. Three of these go on her plan.

First she schedules Tool use with Claude. There she will meet tool functions, tool schemas, message block handling and the sending of tool results, followed by multi-turn conversations with tools and the use of multiple tools. The same module has lessons on the batch tool, tools for structured data, the text edit tool and the web search tool.

Her second block is Model Context Protocol (MCP). That module explains MCP clients, defining tools with MCP and the server inspector. It also has her implement a client, define and access resources, define prompts, and use prompts in the client.

She leaves Agents and workflows for last, which matches its place as the eighth module. It presents three workflow types (parallelization, chaining and routing) before turning to agents and tools and to environment inspection. Its lesson on workflows versus agents is the one that Ines marks as most relevant, because she has not yet decided which of the two her project should be.